Two failures are handled in a beekeeper's Python script that turns hive notes into weekly summaries: a wrong model ID and too many requests. Anything else from the Claude API crashes it with a traceback, and she would like a single log line with the status number and the explanation.

The Anthropic Python SDK has `anthropic.APIStatusError` for this. Placed after the more specific clauses, it catches any other non-2xx HTTP response and exposes `e.status_code` and `e.message`.

```python
try:
    msg = client.messages.create(...)
except anthropic.NotFoundError as e:        # 404
    ...
except anthropic.RateLimitError as e:       # 429
    ...
except anthropic.APIStatusError as e:       # any other non-2xx response
    print(e.status_code, e.message)
except anthropic.APIConnectionError as e:   # no response received
    ...
```

The last clause is needed because a network failure before a response is a different case, caught with `anthropic.APIConnectionError`.